**Q: Our Claude app produces legal briefs, and honestly I can't write down criteria for "sound reasoning". Is an eval still possible?**

It is, through human spot-check grading. For outputs where even a rubric (written criteria for a judge model) is hard to write, a handful of human-graded examples may be worth more than a hundred model-graded ones. Whether a legal brief demonstrates sound reasoning is that kind of question.

Curate a small subset of cases and grade the app's outputs on them by hand. The tradeoff is frequency: depending on a person limits how often the eval can run. Among the four grading methods, ordered roughly cheapest first, it comes last, after programmatic checks, pairwise comparison and pointwise rubrics.